Montgomery County Food Bank in Texas faced a pileup of non-food work on a lean budget, according to its Claude customer case study. With 96% of donations going directly to programs, it had little room for anything other than food. About 25% of the pounds entering the warehouse were non-nutritious, including paper goods, bicycles and pool floats, and staff and volunteers spent hours sorting them. Drivers and operations staff serving 96 partner agencies built up overtime because the food bank accepted every requested delivery time. Donor, email and volunteer records sat in separate platforms.